Someone used to typing `/cost` or `/stats` in Claude Code can keep doing so after version 2.1.118, because both survive as typing shortcuts. What changed in that release is where they lead: each now opens its relevant tab inside a single merged command. The command that absorbed the two of them is `/usage`.